**Approving user-submitted skills before they reach the library**

An owner who wants to check skills and plugins from users before colleagues can get them, including each new version of an already published item, can make owner approval a condition of publishing. The approving owner can also override the offering the user proposed. In Claude Team and Enterprise organizations, this is the "Requires review" choice under Publishing, on the "Policy" tab of Organization settings > Plugins & skills.